Legacy ZDR (Legacy zero data retention) protects a newly created internal organization for staff use of Claude only once it is on there. If the Verification Portal says it copies ZDR to that organization, wait, because requests sent from it earlier are retained. Your other organizations aren't affected. While waiting, don't set up Enterprise Frontier Safeguards (EFS, in beta) or a customer-managed key there, and don't turn off Anthropic Human Review. Any one of those actions stops the copy.